Test plans for a school-cafeteria ordering bot were nearly finished when Mei-Ling added a new heading: "special rules for when Claude calls the supplier's hosted tools." The bot runs on the Claude API, already has tools of its own, and was recently connected to a food supplier's remote MCP server (a third-party server that offers tools remotely through the MCP protocol) using the Anthropic MCP connector API.

She can delete the heading. On Claude Platform, once a remote MCP server is connected, its tools follow the same triggering behavior as any other tool. Being hosted by another company gives them no separate set of rules about when they are called. What Mei-Ling already understands about triggering for the bot's existing tools carries over to the supplier's tools, so one section of the test plan can cover both.